**Is there a label I can filter on to list only the sandbox pods of self-hosted Claude Managed Agents, along with where they're running?**

Yes. Sandbox pods in the `cma` namespace match the label `anthropic.com/role=sandbox`. Custom columns add the runtime class and the node:

```bash
kubectl -n cma get pods -l anthropic.com/role=sandbox \
  -o custom-columns=NAME:.metadata.name,RUNTIME:.spec.runtimeClassName,NODE:.spec.nodeName
```

`NAME` is the pod's name, `RUNTIME` is its RuntimeClass, and `NODE` is the node that it runs on. Run a session first so that a sandbox starts. When sandboxes are set up under `runc`, the standard container runtime, the session's pod should list `runc` under `RUNTIME` and one of your reserved sandbox nodes under `NODE`.